A category manager at a toy retailer spends her weeks in spreadsheets and doubts that a machine's predictions can be trusted with her whole assortment.

Anthropic's Enterprise AI Transformation Guide for Retail gives three reasons why a demand forecasting pilot builds operational confidence. AI augments existing forecasting processes rather than replacing them. Its recommendations can be validated against historical performance. Implementation can start with a single category or region, so she could begin with board games alone and check the recommendations against past results.

The guide also states the value it expects. Organizations reduce stockouts, capturing otherwise lost sales, and reduce excess inventory, which means fewer markdowns, while forecast accuracy improves. Category managers shift from manual number-crunching to strategic assortment decisions. Margins improve through higher full-price sell-through, meaning more goods sell without a discount.